More than 100,000 pages and more than 15,000 forms: those numbers measure the material codified in one company's tax system. The pages include descriptions and interpretations of the tax code, while the forms are federal and state ones for individuals and businesses filing in the U.S. Anthropic's case study gives both counts for Intuit's tax engine, which Intuit pairs with Claude in TurboTax.